The Positioning Statement Framework in the competitive-brief skill of Anthropic's marketing plugin (knowledge-work-plugins repository) calls for defining, or reverse-engineering, a positioning statement for the user's company and for each competitor. It supplies this template: "For [target audience], [product/company] is the [category] that [key benefit/differentiator] because [reason to believe]." The bracketed slots are filled in for each company being analyzed.